A team that keeps downloading CSV files from claude.ai's audit log export and loading them into its own tools is relying on a significantly narrower feature than it could be. That export is CSV download only, caps its lookback window, and omits chat, file, and project content. For recurring, code-driven access to organization events, the feature to standardize on is Anthropic's Compliance API.